Attaching a CMEK key is a lasting commitment. CMEK (customer-managed encryption keys) is the feature in which Anthropic encrypts certain data at rest that Claude stores, using a key from the customer's AWS KMS, Google Cloud KMS, or Azure Key Vault. After the key is attached, it can't be removed, and it can't be replaced. The customer does keep the ability to rotate the key, audit its use, and remove Anthropic's access.